The `"refusal"` stop reason marks a request that Claude Fable 5.2's safety classifiers declined. The response status is HTTP 200, `stop_reason` is `"refusal"`, and a `stop_details` object names the policy area that fired. For a refusal that arrives before any output, two accounting rules apply. Whether it is billed depends on its refusal category. It counts against your rate limits in both cases, billed or not.